A wedding photographer shared a shot-list artifact from Claude by link, and the job is now done. She considers deleting it just to close the link, although she'd like to keep it for herself.

She can stop sharing instead. She opens the artifact, clicks "Share," and under Who has access chooses "Only you," the option on Pro, Max, and Ultra plans. On Team and Enterprise plans, the choice is "Only people invited." To drop one person she added, she opens their access level and selects "Remove." That step matters on Pro, Max, and Ultra, where people invited by email keep access after a switch to "Only you."

Sharing settings can't be changed in Claude for iOS or Claude for Android, so she uses Claude on the web or Claude Desktop. On Team and Enterprise plans, owners can also remove outside access to individual artifacts.